**Q: I'm building a little dashboard of desktop extensions people upload. Which Compliance API event should I watch, and does it tell me the version?**

Watch for `desktop_extension_uploaded` in the Compliance API activity feed, `GET /v1/compliance/activities`. It records a desktop extension being uploaded in either of two ways: globally by an admin, or org-scoped by an org owner.

The version is included. The activity carries `extension_id`, which identifies the extension, and `version`, the version string from the extension's manifest. An optional `attestations` array can appear as well. New versions of an existing org-owned extension have their own type, `desktop_extension_version_uploaded`, so add that if the dashboard should cover updates.

```
GET /v1/compliance/activities?activity_types[]=desktop_extension_uploaded
```